First-time fish keepers ask an aquarium shop's assistant how to set up a new tank, and the sequence of steps comes back buried in one dense block. The developer recently moved the assistant to Claude Fable 5.1 but carried over a long system-prompt section, tagged `<avoid_excessive_markdown_and_bullet_points>`, that tells Claude to write prose, avoid bold and almost never use lists.

That section fits this model poorly. Claude Fable 5.1 already formats sparingly, and a prompt that strict about Markdown (headings, lists, bold text) can suppress structure the content needs, such as ordered setup steps. On Claude Fable 5.1 there are two options: remove the Markdown-minimizing prompt altogether, or replace it with a shorter formatting rule.